Genspark's asynchronous agent, which ran research in the background for minutes instead of answering in seconds, is the subject of a comparison in Anthropic's Genspark customer story. One paying user spent a week with a traditional search engine comparing credit cards against a long list of personal criteria. The user then handed the same question to Genspark's asynchronous agent, which reached the same conclusion in 15 minutes.